While a Claude Managed Agents session waits for the client to act, a new chat message from the user is refused. The client gets a 400 for the `user.message`, even though messages ordinarily queue without waiting for a reply. The state behind this is `stop_reason: requires_action`, in which only settle events are accepted. Sessions with async tools are exempt from the 400, so the rule holds for sessions without them.